Anthropic's article on agentic coding, in which AI agents execute development tasks autonomously, says the most strategic benefit emerges at the organizational level: breaking the linear relationship between system complexity and team size. Traditional approaches demand proportional increases in headcount as software grows more complex. The article claims that a team of ten engineers supported by agentic systems tackles workloads that traditionally require twenty or thirty, and it frames this as multiplying developers' effectiveness rather than replacing them.